Knowing which MCP method broke, such as `initialize` or `tools/list`, narrows down a failed check of an MCP OAuth credential stored in a Managed Agents vault. The Claude API's beta `mcp_oauth_validate` endpoint reports that method name in `method`, inside the object describing the failed probe step. A null in place of the object doesn't prove success, because null also appears when no access token was available to test. The field holding this object is `mcp_probe`.